Claude Managed Agents supports updating an agent's MCP server configuration and tool configuration associated with an active session. The capability was added on May 19, 2026. Both kinds of configuration can be changed while the session is active, so they are not fixed at the values they had when the session began.